The first user of a Claude API application can face a slower start to the response because the system prompt and tool definitions are not cached yet. Latency-sensitive applications can cut this cache-miss penalty, and so lower time-to-first-token (TTFT), by putting that content into the prompt cache ahead of any real user request. The technique is called cache pre-warming.